**Troubleshooting: a long response is still unfinished with automatic resuming on**

*Symptom.* A Python service uses Resumable Messages, the beta Claude API feature that continues a paused turn with a resumption token, and relies on the Anthropic SDK to resume. The returned text still stops early.

```python
from anthropic import Anthropic, BetaAutoResumeMiddleware

client = Anthropic(middleware=[BetaAutoResumeMiddleware(max_resumes=3)])

with client.beta.messages.stream(
    model="claude-opus-5-6",
    max_tokens=32768,
    messages=[{"role": "user", "content": "Write a 20,000-word guide to SQL indexes."}],
) as stream:
    response = stream.get_final_message()

print(response.stop_details)
```

*Cause 1: the resume limit was reached.* Resuming requests can pause just as the first one did, and output that is large next to `max_tokens` or the server timeout can need several of them. Here the SDK stops after three. A higher `max_resumes` permits more, and each extra request is billed by the API.

*Cause 2: no token was returned.* The combined response can also be unfinished because the turn received no token. Inspect `response.stop_details` on the last response.

*Also confirm the model.* Resumable Messages supports `claude-fable-5-2`, `claude-mythos-5-2`, `claude-fable-5-1`, `claude-mythos-5-1`, `claude-fable-5`, `claude-mythos-5`, `claude-opus-5-6`, `claude-opus-5-5`, `claude-opus-5`, `claude-sonnet-5-6`, `claude-sonnet-5-5`, `claude-sonnet-5`, `claude-haiku-5-5` and `claude-opus-4-8`.

*Other languages.* The same limit concept applies to `betaAutoResumeMiddleware()` in TypeScript, `BetaAutoResumeHandler` in C#, `betaresumption.WithResumes()` in Go, `BetaAutoResumeInterceptor` in Java and `beta_max_resumes()` in Rust.

*Terms.* Beta use falls under your agreement with Anthropic, such as the Commercial Terms of Service, together with the Beta Services section of the Service Specific Terms.